Coupler.io can blend data across sources, according to its listing in the Claude plugin marketplace. The listing says users can combine data from multiple sources and interact with the result directly in their AI chat. A related feature, titled "Turn your data into dialogue," says users can analyze, explore and automate insights directly in Claude. Both claims are the listing's own.